The wage-hour-qa skill, in the employment-legal plugin of Anthropic's claude-for-legal repository, gives the FLSA statute of limitations as 2 years, extended to 3 years for willful violations, citing 29 U.S.C. §255(a). Claude is instructed to state the lookback period explicitly. Unless the user has already established the willfulness posture, meaning whether the violation is treated as willful, Claude computes both bookends rather than choosing one.